**Six steps from client background to meeting materials**

Six numbered steps carry a client review from background information to finished documents in Anthropic's anthropics/financial-services GitHub repository. Client Context comes first, followed by Portfolio Performance and then Allocation Review. Talking Points is the fourth step, Proactive Recommendations the fifth, and Output the last. This is the workflow laid out by the `client-review` skill, which belongs to the repository's meeting-prep-agent plugin.